Trusted Devices, when your organization requires it, makes Claude Code Remote Control unavailable for as long as `DISABLE_TELEMETRY` or `DO_NOT_TRACK` is set. Remote Control is the feature for continuing a local session from claude.ai/code or the Claude mobile app. To use it in such an organization, unset whichever of those two variables you set. Sessions may still not connect automatically after that. If so, run `/config` in Claude Code and turn on **Enable Remote Control for all sessions**.